**Three things to check when `gh pr create` fails**

A failing `gh pr create` can be approached with three checks. First, the GitHub CLI (`gh`) has to be installed, which on macOS is done with `brew install gh`; installation information is also at cli.github.com. Second, it has to be authenticated:

```bash
gh auth login
```

Third, the repository needs a GitHub remote. These are the remedies in the README of Anthropic's Commit Commands Plugin for cases where its `/commit-push-pr` slash command, which depends on `gh pr create`, does not manage to open a pull request.